**Q: Besides clicking and typing, can the browser-use-demo do things like grab a close-up of part of the page, or pause for a bit? I couldn't tell what else it carries over from computer use.**

It can do both. The browser-use-demo in Anthropic's claude-quickstarts repository shares four more actions with computer use:

- `screenshot` captures the current viewport.
- `scroll` scrolls in a direction and requires `scroll_direction`, `scroll_amount` and `coordinate`.
- `zoom` takes a zoomed screenshot of an area and requires `region`, given as x1, y1, x2, y2.
- `wait` pauses and requires `duration`, in seconds from 0 to 100.

The close-up is `zoom`, and the pause is `wait`. Note that `scroll` differs from the browser-only `scroll_to` action, which takes an element `ref` and scrolls that element into view.